**Where to submit after browsing partner products and plugins on the web**

Someone looking through plugins, connectors, partner products, and service partners on claude.com may search for a form to add their own plugin. No such separate form exists for that site, which is Claude Marketplace (claude.com/marketplace). Submissions go to Anthropic's directory, the in-Claude catalog at claude.ai/directory, through the developer portal at claude.ai/directory/manage.